Fast mode outside the first-party Claude API is narrow. Amazon Bedrock does not support it, and Claude Platform on AWS does not either. Google Cloud Vertex AI offers it for Claude Fable 5.2 and Claude Mythos 5.2 only, with Claude Opus 5.6 added if the Fast Mode page lists it there. Microsoft Foundry serves it for Claude Opus 5.5 solely as hosted on Azure, through a separate deployment called `claude-opus-5-5-fast`.